Applying from a vendor's link is a route into Anthropic's programs for companies that use Claude inside a software vendor's product, for example a coding assistant or a customer support tool. The vendor supplies the link, and the company uses it to ask Anthropic for zero data retention or Enterprise Frontier Safeguards (EFS, in beta) on the requests that it sends through that product. The route is meant for companies whose vendor asked them to apply. A company with no such request from a vendor uses the standard Enterprise Frontier Safeguards application.